After a `503` response, a mobile app studio's sync tool decides whether to retry by looking for a matching event in the change history. It sometimes concludes that a credential was saved when it was not.

The tool is changing a Claude Tag Bundle through the Claude Tag API (beta, Claude Enterprise organizations only). When such a request returns `503`, the Activity Feed might disagree with what was stored, in a different way for each part:

- **Repositories:** an event can be recorded with an empty list of repository changes.
- **Plugins:** there might be no event at all.
- **Credentials and domain entries:** events can be recorded even though nothing was stored.

The reliable check is to read the Bundle itself. Depending on what the failed request touched, the tool reads the Bundle's repository lists, plugin list, credential list, or domain entries, and bases its retry on that result.